A startup sells a helpdesk chatbot to online shops and runs it on Claude Platform on AWS. The founder would like to enroll in Anthropic's enterprise safeguards program and pass it along to those shops as part of the product.

Two conditions apply to Enterprise Frontier Safeguards (EFS), which is in beta. The first is eligibility: only eligible organizations can get EFS, so an organization that Anthropic hasn't approved must apply for it first. The second is scope: EFS is for the organization's internal use only, unless Anthropic approves the company to offer EFS to its customers.

For the startup, ordinary access would cover internal use, such as a tool for its own engineers. Offering EFS to the shops requires Anthropic's approval of the company to offer it to customers.